A freelancer is reviving a client's Ruby email classifier that was written in mid-2025 and references several old Claude models, including a Haiku model for cheap sorting. Before upgrading, she wants to know where the library dropped or flagged old models so that she can check those references first.

Two releases of the Anthropic Ruby SDK (anthropic-sdk-ruby) matter. Version 1.3.0, released on 2025-07-28, removed older deprecated models. Version 1.23.0, released on 2026-02-19, deprecated haiku-3.

These were different actions: 1.3.0 was a removal, and 1.23.0 was a deprecation. When crossing 1.3.0, she should confirm that each old model her code names is still present in the SDK. When crossing 1.23.0, she should plan a replacement for haiku-3.